**Q: Who do I ask to kill a Tunnels API key in Claude Enterprise, and what should I tell them to click?**

Ask an Owner, which here means someone with the Owner or Primary Owner role. You can send them these directions:

1. Open **Organization settings > Tunnels**.
2. Find **Tunnels API** and click **Manage keys**.
3. Revoke the key.

If a research preview MCP tunnel was installed with that key, the revocation belongs before the migration starts, and it's needed again after each later use of such a key. For Helm installs, the key stays recoverable from the cluster's release history Secrets until it's revoked.